**Q: Browser `scroll` in the Claude Messages API: can I point it at an element like "ref_7", and which directions work?**

An element reference won't do. The browser toolset's `scroll` action scrolls at a viewport position, and its `target` must be a coordinate target, the `BrowserCoordinateTarget` type, which gives `x` and `y` in viewport pixels. The `scroll_direction` field accepts four values: `"up"`, `"down"`, `"left"` and `"right"`. An input looks like this:

```json
{
  "scroll_direction": "down",
  "target": {"type": "coordinate", "x": 400, "y": 300}
}
```

When the goal is to bring a particular element into view by its reference, the toolset has a different action, `scroll_to`, whose `target` is a `BrowserRefTarget`.